# Anthropic's Sales Plugin: Scope and Design

The Sales plugin is one of the plugins in Anthropic's GitHub repository anthropics/knowledge-work-plugins. It is designed primarily for Cowork, Anthropic's agentic desktop application, and it also works in Claude Code. Its scope is the whole sales day: prepping calls, summarizing them and following up, researching accounts, working deals, reviewing pipeline and writing the forecast.

The plugin's work is divided into skills, each of which handles one task such as a pre-call brief or a deal review. Version 2.0 raised the number of skills from 9 to 36. The additions cover deal reviews, close plans, stakeholder maps, renewals, customer health, lead routing, CRM updates, meeting booking, inbox sweeps and team pipeline views.

A seller's information can reach the plugin in two ways. The first is through the tools the team already uses: the CRM (the customer relationship management system that holds accounts and opportunities), email, calendar, chat and the call recorder. The second applies when nothing is connected. In that case the user uploads a file, such as a pipeline export, a transcript or a list of accounts, and the skill works from it.

Version 2.0 does not assume one vendor's setup. Its skills read the stages and fields defined in the user's own CRM, and they work the same on Gmail or Outlook and on Slack or Teams. The plugin needs no settings file. When a skill cannot find something, it asks the user for it once.